**Q: If my two model choices for the advisor tool don't match up, does the request just run without the advice?**

No, the request fails. The advisor tool (beta, header `advisor-tool-2026-03-01`) involves two models. The executor does the task and is set in the request's top-level `model` field. The advisor gives guidance mid-generation and is set in the `model` field inside the `advisor_20260301` tool definition. When those two are not a supported combination, the Messages API returns a `400 invalid_request_error`, and the error names the pair it rejected.

Check the combination before you send anything. Each executor has its own set of accepted advisors. Claude Sonnet 5.6 as executor with `claude-opus-5-6` as advisor passes, for example, while Claude Sonnet 5.6 with `claude-opus-4-8` gets the 400.